**Q: How do I install the Blast Radius mod properly instead of passing a flag each time, and how do I get rid of it later?**

Install it from the local marketplace. Blast Radius is the Claude Code mod that holds risky shell commands for your decision, and it lives in the `claude-code/mods` folder of the claude-code-playground repository. From inside that folder of your clone, add the folder as a marketplace and then install the mod:

```bash
claude plugin marketplace add ./
claude plugin install blast-radius@claude-code-playground-mods --scope user
```

The `./` refers to the folder you are in, so run this from `claude-code/mods`. Removal uses the same plugin name and scope:

```bash
claude plugin uninstall blast-radius@claude-code-playground-mods --scope user
```